**Q: What is an ID-JAG in MCP? Is it the token my client sends to the MCP server?**

It isn't the token used for API calls. ID-JAG stands for Identity Assertion JWT Authorization Grant, a special type of token in the Enterprise-Managed Authorization extension for the Model Context Protocol (MCP).

The extension sets up a delegated authorization flow in which the enterprise identity provider (IdP) acts as an intermediary between the MCP client and the MCP server. Two steps involve the ID-JAG. First, the MCP client requests it from the enterprise IdP. Second, the client exchanges it for an access token from the MCP server's Authorization Server. That access token, not the ID-JAG, is what the client presents when it calls the MCP API.